The Cash Flow Statement and Balance Sheet tabs belong to the Excel model that Task 2 (Financial Modeling) of the initiating-coverage skill builds, as defined in Anthropic's financial-services repository. The Cash Flow Statement tab covers operating, investing and financing activities. The Balance Sheet tab covers assets, liabilities and equity. Both show historical and projected figures, and the skill tells Claude to include each statement in full with all line items.